**`ReadMcpResourceTool` input (Python Agent SDK)**

`ReadMcpResourceTool` is the name of the built-in tool that reads one resource from an MCP server. Its input has two fields, and both are typed `str`. `server` is the name of the MCP server, and `uri` is the URI of the resource to read from it.

```python
{
    "server": str,  # The MCP server name
    "uri": str,  # The resource URI to read
}
```